Four headers accompany a hand-built Managed Agents user message in Python: `x-api-key`, `anthropic-version: 2026-10-21`, `anthropic-beta: managed-agents-2026-04-01`, and `content-type: application/json`. To tie the resulting Claude API spans to your own OpenTelemetry trace, the dict also needs the current span's trace context before the POST to the session's events URL. The line that copies it in is `TraceContextTextMapPropagator().inject(headers)`.

```python
import os
import httpx2
from opentelemetry.trace.propagation.tracecontext import TraceContextTextMapPropagator

headers = {
    "x-api-key": os.environ["ANTHROPIC_API_KEY"],
    "anthropic-version": "2026-10-21",
    "anthropic-beta": "managed-agents-2026-04-01",
    "content-type": "application/json",
}
# Copy the active span's trace context into the request headers.
TraceContextTextMapPropagator().inject(headers)

httpx2.post(
    f"https://api.anthropic.com/v1/sessions/{os.environ['SESSION_ID']}/events",
    headers=headers,
    json={
        "events": [
            {
                "type": "user.message",
                "content": [{"type": "text", "text": "Summarize the open issues"}],
            },
        ],
    },
)
```